# Worked Example: Two Tool Requests in One Claude API Response

Suppose a Python application sends a user message to the Claude API along with the tools it has available, and the task involves working out "10 + 10" and "30 + 30". Claude can request multiple tools in a single response, so one reply may cover both sums.

**What arrives.** The response's `message.content` is a list of blocks. Here it holds a TextBlock and two ToolUseBlocks, one for each sum. A tool use block is Claude's request that your application run a tool.

**Picking out the requests.** The text block needs no execution, so filter the list by type:

```python
tool_requests = [
    block for block in message.content if block.type == "tool_use"
]
tool_result_blocks = []
```

For this response, `tool_requests` has two entries.

**Answering each one.** Loop over the requests, run each tool separately, and build one tool result block per request. With the tool's return value stored in `tool_output`, a successful result looks like this:

```python
tool_result_block = {
    "type": "tool_result",
    "tool_use_id": tool_request.id,
    "content": json.dumps(tool_output),
    "is_error": False
}
```

The output is serialized with `json.dumps`. The `tool_use_id` field copies the `id` of the tool use block being answered, and those matching IDs are what link the result for "10 + 10" to the first request and the result for "30 + 30" to the second. Every tool use block must receive a corresponding result, so two requests produce two result blocks.

**Continuing.** Send the result blocks back to Claude as a user message. Claude then responds again with text, further tool requests, or both. The cycle of executing all requested tools and returning their results repeats until Claude provides a final answer.